A cost accountant opens the plant's consolidated dataset and finds that some rows of booked hours are labeled `probable_standard` and others `recorded`. She needs to see the arithmetic before she explains the labels to the plant manager.

Both labels come from the backflush check in the data-consolidate skill of the Claude for Manufacturing plugin. The check marks an operation actuals row `probable_standard` when its run hours per unit are within 1% of the routing's run standard, or within about 1% of another closed production work order for the same part and operation. The supporting figures go in the `confidence_reason` field: which work orders, the per-unit values, and the percentage apart. That field is where she finds her evidence. Every actuals row that is not marked `probable_standard` is marked `recorded`.